**What must my server enforce for signed-in users when my site is framed inside an MCP App in Claude?**

Do all four of these on the embedded site's server:

1. Send a `frame-ancestors` directive in `Content-Security-Policy` to restrict which pages can frame the site. It lists `https://claude.ai` and your connector's exact sandbox host under `claudemcpcontent.com`.
2. When a request relies on the session cookie to change data or open a WebSocket, accept it only if its `Origin` header is your site's own origin.
3. Refuse a request relying on the session cookie whose `Sec-Fetch-Site` is `cross-site`, unless `Sec-Fetch-Mode` is `navigate` or `Origin` is your site's own origin.
4. Return `Cache-Control: no-store` with each response containing the user's data, including scripts and style sheets.